The counter-notice layout in the takedown skill of Anthropic's claude-for-legal ip-legal plugin has five parts. It opens with the subscriber's address block and the date. A recipient line follows for the service provider's designated DMCA agent, the same agent that received the original takedown. Next is the line "Re: Counter-Notification pursuant to 17 U.S.C. §512(g)", then the four statutory §512(g)(3) elements, numbered or clearly set apart. A signature line ends the document.